**Client authentication: what it proves and where it stops**

Client authentication, in Linked billing (beta on Claude Platform), shows `auth.claude.com`, Anthropic's authorization server, that a request comes from your app. Its job ends there. It doesn't let your back end call the Claude API. For those calls, the back end acts as the operator service account, which authenticates through a federation rule of its own, set up separately from client authentication.